To learn that a new Safety Case has arrived under the Enterprise Frontier Safeguards beta, a team has two choices. It can watch its Case bucket, the storage in its own cloud account where Anthropic writes Safety Case files, or it can poll the Safety Cases API, a beta API offered on select platforms. One of these checks is needed because Anthropic doesn't send webhooks for Safety Cases.